**Recipe: cache a growing tutoring conversation with the Anthropic Python SDK**

*Problem.* A language-tutoring app resends its entire message history to Claude Opus 5.6 on every turn, and that history only gets longer.

*Solution.* Turn on automatic prompt caching by passing `cache_control` as a top-level argument.

```python
client = anthropic.Anthropic()

response = client.messages.create(
    model="claude-opus-5-6",
    max_tokens=1024,
    cache_control={"type": "ephemeral"},
    system="You are a patient Spanish tutor.",
    messages=[
        {"role": "user", "content": "How do I say 'I was tired'?"},
        {"role": "assistant", "content": "Estaba cansado, or estaba cansada."},
        {"role": "user", "content": "Why is it not 'era'?"},
    ],
)
print(response.usage.model_dump_json())
```

*Discussion.* Prompt caching reuses a previously processed prompt prefix to cut cost and latency. The point where the cached prefix ends is called the breakpoint. In automatic mode the system sets it on the last cacheable block, caches everything through that block, and advances it as turns are added. The app never has to relocate a marker, which is why this mode is the best match for multi-turn conversations. The last line prints the usage for the response as JSON.

*Variation.* To decide precisely what gets cached, put `cache_control` on individual content blocks rather than at the top level. Those markers are explicit cache breakpoints.

*Scope.* The argument is needed because caching in the Messages API is opt-in. Managed Agents behaves differently: caching there is always on, entries have a 5-minute lifetime by default, and cache reads and writes are reported in the session's usage.